"Setting up Claude's workspace..." is a status message in Claude Cowork, the feature in which Claude works through the steps of a task that the user describes. It means that Claude Desktop is downloading the workspace for running tasks on the user's own computer. Users of the legacy Cowork setup, where **Chat** and **Cowork** are separate options in the message box, can read it as a sign that this download is in progress.